**MCP Logging: deprecation and migration**

Logging is a Deprecated feature of the Model Context Protocol (MCP) specification, so it remains specified but is scheduled for removal. SEP-2577 deprecated Logging in specification revision 2026-07-28, and its earliest removal (the point of eligibility for removal) is the first revision released on or after 2027-07-28. The migration path from Logging has two parts: log to `stderr` for stdio transports, and use OpenTelemetry for observability.